An office manager is opening an infusion clinic's second location in another state. Her sticky-note list reads: who is our Medicare contractor there, what changed recently, and is this drug excluded because patients give it to themselves?

Each item maps to a helper tool in the CMS Coverage connector for Claude. `get_contractors` identifies Medicare Administrative Contractors (MACs) by region. `whats_new_national` and `whats_new_local` monitor recent policy changes. `sad_exclusion_list` checks self-administered drug exclusions. Once CMS Coverage is connected, she can put the three questions to Claude in ordinary language, for example "Show me recent LCD updates for my Medicare contractor", where LCD stands for Local Coverage Determination. The connector covers Medicare Part B only, so the exclusion check does not extend to Part D prescription drug formularies.